# Code review: permission handling in a host built on the Claude Agent SDK for TypeScript 0.3.336

**Comment 1, the mode switch.** The pull request contains this line, where `q` is a `Query`:

```ts
const pending: Promise<void> = q.setPermissionMode(mode);
```

It won't compile. Version 0.3.332 changed `Query.setPermissionMode()` to resolve with `{ mode }` or `undefined`. Use the result, and allow for its absence:

```ts
const result = await q.setPermissionMode(mode);
const modeInEffect = result?.mode;
```

**Comment 2, automatic answers.** The host answers some permission requests itself, with no person involved. Version 0.3.336 added `config` to `PermissionDecisionClassification` for this case: a permission answer that the host made without asking anyone. Please report those answers as `config`.

**Comment 3, the `PermissionRequest` hook.** The hook rewrites shell commands, and its comment assumes that the original command determines sandboxing. Version 0.3.328 changed that. The permission check on the rewrite decides the sandbox, and a sandbox-excluded rewrite runs outside it. Compare each rewrite with our exclusions. The `canUseTool` path was left unchanged.

**Comment 4, excluded paths.** `permissions.workingDirectoriesExclude`, added in 0.3.329, lists paths that the working-directory read and write blocks treat as outside. You placed it in the project settings file, where it isn't read. Only `--settings` and settings that the host sends can supply it.

**Comment 5, the `settings` string.** It is assembled by hand. Version 0.3.330 made `query()` fail with an error on a JSON string that doesn't parse, so handle that error. Also log the `system/informational` warning tagged `settings_not_in_effect`, added in the same version, which signals that `settings` or a user, project or local file failed validation.